**The analysis features seem to have vanished**

A high school physics teacher used Claude Science yesterday to fit curves to his students' pendulum measurements. Today he opened an Incognito chat in Claude to try a throwaway idea with the same data, and Claude Science isn't doing the work.

The chat type is the cause: Claude Science doesn't work in Incognito chats. To get it back, he should start a chat that isn't Incognito and make his request there. With Claude Science turned on in Claude, Claude writes and runs Python code, R code, and shell commands. Code runs in Anthropic's cloud by default, where NumPy, SciPy, Matplotlib, pandas, and other common scientific packages are ready for his curve fit.